**Does refining the threat model just re-score the first draft's rows, or did the agent add anything?**

It added rows too. In the Claude Cookbook recipe "The vulnerability detection agent" (April 22, 2026), the initial draft for the demo CLI `canary` stopped at T7. The refined `THREAT_MODEL.md`, written by `claude-opus-4-7` through the Python Claude Agent SDK, contains four more threats marked "(new)":

- T8, social-engineering delivery: the file arrives as an email attachment, messenger drop or browser download.
- T9, file-association or handler registration: a double-click invokes `canary`.
- T10, post-exploitation blast radius: with no sandbox, code execution has the user's full authority.
- T11, corpus/fuzzing exposure: `afl-fuzz` or `libFuzzer` will produce crashing inputs in the first hour.